**Rechecking MCP server status mid-session**

An application built on the Claude Agent SDK sometimes needs a fresher view of its MCP servers (external tool servers that use the Model Context Protocol) than the `init` system message gave at the start of the query. This matters most for a server listed there as `"pending"`, which should not be treated as a failure. Python code gets current statuses from `ClaudeSDKClient.get_mcp_status()`. TypeScript code gets them from `mcpServerStatus()`, a method on the query.